# Lumonic: Portfolio Data Inside Claude

Lumonic is a plugin in the Claude marketplace, listed under the description "Analyze portfolio data and reporting in Claude." It connects Claude to portfolio monitoring and reporting data that is permission-aware. The meaning of that term is concrete: Claude can reach only those Lumonic workspaces, and only that data, which the authenticated user is able to access.

The marketplace listing names seven uses for the plugin. A user can discover entities, fields, dimensions, and metrics; build portfolio tables; summarize reporting status; identify missing submissions; validate LX expressions; generate refreshable Excel formulas; and inspect source context or traceback links.

Discovery comes first among these uses, and eight of the plugin's tools concern namespaces, entities, dimensions, schemas, and discovery. Two begin with the word namespaces: `namespaces_list` and `namespaces_list_relationships`. Another two concern entities: `entities_list` and `entities_list_related`. Dimensions have a single tool, `dimensions_list`. Schemas have `schema_groups_list` and `schema_list_properties`, and the group ends with a search tool, `discovery_search_properties`.

Resources and skills each have a pair of tools that follow the same naming pattern, one ending in list and one ending in read. For resources, the pair is `resources_list` and `resources_read`. For skills, it is `skills_list` and `skills_read`.